**Q: I send full-size screenshots to Claude's computer use toolset and count on the API to shrink them. That works, doesn't it?**

It doesn't with `computer_toolset_20260801`. A screenshot or zoom image beyond the model's image limits isn't downscaled; the oversized `tool_result` image is refused with a validation error. Resizing is your application's job, before the image goes back.

Every model that supports the toolset accepts up to 2,576 pixels on the long edge and 4,784 visual tokens in total, computed as `⌈width / 28⌉ × ⌈height / 28⌉`. Remember the scale factor you applied, because Claude's coordinates refer to the full-display screenshots it receives. Divide by that factor to get screen positions:

```python
screen_x = x / scale
screen_y = y / scale
```